Webflow SEO & Lead Generation – Automations.app is a plugin that appears in the Claude marketplace on claude.com. Its job is to audit a Webflow URL. Where the audit turns up gaps in SEO (search engine optimization) or in lead capture, the plugin converts those gaps into practical changes, according to its marketplace listing.